Autoscaling changes one step in upgrading self-hosted Claude Managed Agents on Kubernetes. Before the switch, you stop the servers by scaling their Deployment to zero replicas. With autoscaling in use, the usual `helm upgrade` of the server chart (`kubernetes/server/chart`) leaves those stopped servers stopped. Getting them running takes a separate procedure for autoscaled servers, which has two steps.